Students using a homework-help app wait too long for hints, and the developer has a scored eval for this Claude API workload plus a list of nine ideas to compare. No money has been approved for testing, and no approval is coming this term.

The measured latency search, which weighs many changes against each other in stages on an eval, does not fit yet. It assumes three things together: the project has an eval that covers the workload, many changes are to be weighed against each other, and a budget for measuring is approved or about to be. This project has the first two and lacks the third. With any one missing, the approach is to try one change instead. Were a budget about to be approved, all three conditions would hold, and the search could begin with agreeing the plan.